Before trying to resume after a `pause_turn`, `max_tokens` or `server_timeout` stop, a Go or C# program using Claude's Resumable Messages beta can read `Resumption` in `StopDetails` to learn whether the token is missing. A Java or PHP program reads `resumption` in `stopDetails` for the same purpose. In the API's own naming, the location is the `resumption` field of `stop_details`, and a stop without a token gives that field the type `unavailable`.